**I've done a lot of UI automation, and my habit is to move the pointer first and click second. I take it that's the intended pattern for `mouse_move` in the Claude Messages API's `computer` toolset?**

It isn't. The `mouse_move` tool (input type `ComputerMouseMoveInput`) moves the cursor to a specified (x, y) pixel coordinate, but its description limits when to use it: "Use this ONLY to hover without clicking; otherwise use a click action directly." So `mouse_move` is meant for hovering. When the goal is a click, the direct route is a click tool such as `left_click`, `middle_click` or `right_click`, each of which can click at a specified (x, y) pixel coordinate without a separate move beforehand.